**Should I keep asking Claude Tag for recaps every morning?**

*My routine is coffee, then a long stretch of re-reading Slack channels. I could ask @Claude for a recap each day, but that feels repetitive. Is there a better option?*

Schedule the recap instead. When re-reading channels eats the first part of every morning, Claude Tag can post a daily rollup, meaning a recurring summary, before your day starts. A single Slack message sets it up:

```text
@Claude every weekday at 9am, post a summary of open threads in this channel and anything that looks like it's waiting on someone.
```

Paste it in a channel Claude is in. One-off recaps remain useful for occasional gaps, like a thread that hit forty replies overnight or a channel you skipped for a week.